How current is the trial data that Claude retrieves, and where does it come from? Study sponsors submit registration data, and a PostgreSQL database receives updates with it every day. Records are structured into fields covering study design parameters, outcome measures, eligibility criteria, locations, interventions and conditions, with conditions expressed in MeSH terminology. ClinicalTrials.gov's RESTful API v2 reads from this database, and that API is what Claude's ClinicalTrials.gov connector queries.